An administrator who wants the organization's own guidance added to Claude's system prompt in Claude Desktop on third-party (3P) deployments has room for up to 3,000 characters. Claude is told to rank this text above a user's personal preferences. The text works as guidance for the model and is not enforced as a control. The setting is "Organization instructions", the string key `organizationInstructions`, which Claude Desktop has supported since version 1.37937.0.